When Claude calls a weather tool defined in C#, a delegate does the work. This one reads the `location` input and returns a string result:

```csharp
Run = (toolUse, _) =>
{
    var location = toolUse.Input["location"].GetString();
    return Task.FromResult<BetaToolResultBlockParamContent>(
        $"Weather in {location}: 20°C, sunny"
    );
},
```

The delegate is assigned to `Run`, while the JSON schema that declares `location` is supplied through `Definition`. Both are set on a `BetaRunnableTool`, which is how the Anthropic C# SDK defines each tool for its beta tool runner, the helper that executes tools automatically.